A software vendor whose product passes customer requests to Claude wants to offer Enterprise Frontier Safeguards (EFS), a beta program, and its admin has three open questions. One concerns the terms, another the bucket, and the last the workspaces. All three are handled in one place, the EFS guide titled "Set up your organization", which is written for companies that serve Claude to customers of their own.